A bank account number can turn up inside the counterparty that Schwab reports on a money movement. Claude's instruction is to give the name of that counterparty with any account number masked. Masking is not enough for a taxpayer ID, which is withheld entirely, and the IDs of positions, lots, transactions, alerts and feeds are withheld too. These limits are set in `providers/schwab/read-accounts.md`, part of the Claude for Financial Advisors plugin.